# Questions about removing things with the Anthropic Terraform provider

Deleting text from a Terraform configuration does not always remove the thing it described. These answers cover four cases.

**I deleted the `workflows` line from my agent's multiagent settings. Are workflows off?**
No. When `subagents`, `workflows` or `advisor` disappears from the configuration, the agent retains its current value. Switch a setting off explicitly, inside the `multiagent_20261001` object of the agent's `multiagent` argument:

```hcl
multiagent = {
  multiagent_20261001 = {
    workflows = { disabled = {} }
  }
}
```

**I deleted a protected resource's whole block. Why does the provider still refuse to destroy it?**
The `deletion_protection` argument, which blocks destroys and replacements, is read from Terraform state. It therefore remains in force without the block, and in this it differs from `lifecycle { prevent_destroy = true }`. Reading from state also means that disabling protection and destroying the resource cannot happen in the same apply.

**What does `terraform destroy` do on Claude Managed Agents on Amazon Bedrock?**
An agent is archived for good, while a memory store or a memory is deleted. Agents and memory stores on that platform, which are beta resource types, have deletion protection, so turn it off in an earlier apply if it is on.

**Does `create_before_destroy` make a forced service account replacement go through?**
Only if the name changes. Terraform brings up the new account first and archives the old one second. A name cannot belong to two unarchived service accounts at once, so the create step fails. Set a different `name` for the new account in the apply that replaces the old one.